**`enabled_events` on an organization webhook update**

`enabled_events` is the optional array that sets which event types the Claude API delivers to an organization webhook endpoint. In an update, the array replaces the whole set and does not add to it. An empty list is the exception: it leaves the set unchanged instead of clearing it.

```json
{"enabled_events": ["external_key.failed"]}
```

After this body is sent, `external_key.failed` is the only enabled type. The update operation is in beta, requires `anthropic-beta: webhooks-2026-10-07` and per-organization activation by Anthropic, and is unavailable with HIPAA readiness enabled.